A volunteer who organizes an online book club keeps running into the same trouble: one member's microphone picks up a barking dog, shy readers won't interrupt, and side comments get lost. Her nephew is building the club a video page and wonders whether he must write moderation and messaging tools himself.

He doesn't, if he uses the Zoom Video SDK UI Toolkit, Zoom's set of ready-made video interface components. The Zoom plugin's pre-built video UI guide lists four more features among those included out of the box. Chat provides in-session messaging with emoji support. The participants list shows who is present and gives the host controls such as mute and remove. The settings panel handles device management, quality statistics and theme selection. Reactions include emoji reactions and a raised hand, which lets a quiet reader ask for a turn while the organizer mutes the noisy line.